**Q: I was browsing the plugins on claude.com and noticed something called Daloopa. What does it actually do?**

Daloopa is a connector in the Claude marketplace on claude.com, and you attach it to Claude through the "Add to Claude" button on its listing page. Its purpose is to bring company financial information into Claude. The listing's one-line summary reads "Financial fundamental data and KPIs with hyperlinks." KPIs are key performance indicators, the metrics used to track how a business is doing, and fundamental data means the financial figures that public documents report about a company. The hyperlinks matter because they lead from a figure back to the document it was drawn from. Once added, Daloopa serves as a data supply for financial work done in Claude.